**The race pattern in SEP-1686**

The race pattern was the graceful-degradation mechanism in SEP-1686, a Model Context Protocol (MCP) proposal for tasks created 2025-10-20. After sending a request, the client waited on two paths at once. One path was the original request's response. The other was the `notifications/tasks/created` notification, followed by polling for the task's result. The client took whichever path completed first. Because of this, the design required neither capability negotiation nor version detection. SEP-1686 is a historical record of that design, and the current MCP specification is the authority.